A queue of session IDs waiting for transcript retrieval should lose an entry once that transcript is unrecoverable. For local sessions (run on users' machines) in the Claude Compliance API, that point comes when a read returns the 404 `Local session not found.` and the session has also vanished from the listing. Its disappearance means the content passed its retention period or the session left the organizations the key can read. The listing to consult is `GET /v1/compliance/apps/sessions/local`.